**A gateway's own system message can break Claude Code requests**

A proxy or LLM gateway sitting between Claude Code and the API may insert its own system message at a position the API refuses. Claude Code can't take that message out, so the 400 reaches the screen. Before v2.1.280 the same failure also surfaced for Claude Code's own system messages and repeated on each later turn of the conversation, because those versions didn't recognize the API's wording. The error reads `API Error: 400 ... role 'system' must precede an 'assistant' message or end the array`.